**Polling a Message Batch until it completes**

To check whether a Message Batch has finished, a client of the Claude API's beta Message Batches API can call the retrieve operation repeatedly, since that operation is idempotent. Getting the actual results is a separate step: the client reads the `results_url` field from the retrieve response and sends a request there. The operation used for this polling is "Retrieve a Message Batch," with the batch's ID placed in the path:

```
GET /v1/messages/batches/{message_batch_id}
```